**Giving one team a plugin that the rest of a Claude organization doesn't see**

An organization may want a plugin installed by default for a single team and hidden from everyone else. Whether Claude offers a setting for this depends on the plan. Team plans lack any group setting. On Enterprise plans, the answer is to limit the plugin by user group, assigning that group an availability of its own for the plugin.